**Solo developer with an individual Claude Console account. How do I make an Admin API key for usage reports?**

You need an organization first, because an individual Claude Console account can't create an Admin API key. Open the Organization settings page in the Claude Console at `platform.claude.com/settings/organization` and set up an organization there. The Admin API key (`sk-ant-admin01-...`) is one of the credentials accepted by the Usage and Cost API, the legacy Admin API endpoints for usage and cost reports. The Usage and Cost Analytics API (beta), recommended for new integrations, also accepts it for Console organizations.